After his company moved Claude Desktop from its cloud provider to Claude Enterprise, a market analyst named Tomás opens a familiar project and finds an empty folder. His weekly scheduled task still points at his old reports directory but can't do anything there.

The cause is `allowedWorkspaceFolders`, the administrator's list of folders that Claude may use. His reports directory isn't on it. The migration treats folders outside the list differently depending on the item:

- Sessions arrive without those folders.
- Projects get a new, empty folder instead, inside the `Projects` folder of the Claude files folder (by default `~/Claude`, or `~/Documents/Claude` on older installs).
- Scheduled tasks and Code sessions keep their folders but can't work in one that is outside the list.

Projects that already sat directly inside that `Projects` folder keep their folder. A project that had no folder receives one there.